**Q: Just checking: with discernment-nudge, I still get my full answer before any of the reflection questions, correct?**

Correct. The discernment-nudge skill in Anthropic's anthropics/skills GitHub repository tells Claude: "Always answer the question completely first." The nudge, which is the skill's term for two or three follow-up questions tied to specifics of the answer, comes afterward. Claude is told to append it as plain text after a blank line at the end of the answer. The skill also says that the nudge should be easy to skip.